Three habits make parsing a structured output from Claude Sonnet 5.6 safe. Find fields by their keys, as the order might differ from the order in the schema. Skip earlier blocks that may contain incomplete JSON, and read from the final `text` block. In the Python and TypeScript SDKs, add error handling for the JSON error that can be raised by `client.messages.parse()`.